Priya builds internal tools at a small market research firm, and she does most of her coding with Claude Code. Her next project needs live information from the web: pages to read, searches to run and product records to collect. She wants those abilities inside the coding agent that she already uses.

The Bright Data plugin, listed in the Claude marketplace, addresses this need. It integrates Bright Data's web infrastructure into Claude Code, and it covers four kinds of work: web scraping, Google search, structured data extraction and MCP tools. With the plugin, Priya's agent can fetch a page, look something up on Google or pull fields from a supported website. She asks in ordinary language, for example with the prompt "Scrape https://example.com as markdown".